Code that watches only for API errors will not see every declined Claude request, because one kind of decline arrives as a normal response. On some Claude models, safety classifiers are able to turn a request down, and the result is not delivered as an error. Claude Platform calls these declines classifier refusals.